**Can a Claude for Government user move their own Claude Desktop chats to another computer without IT copying folders?**

Only if an administrator has turned on **Export and import between computers**, which is off by default. With it on, the user saves a zip file of their computer account's Claude Desktop data and imports it on the other machine.

Consider a few properties before enabling it. The zip file is unencrypted. Any user in the same tenant who has the setting on can import it, not just the person who exported it. The file also never passes through the Claude for Government service, and the service keeps no record of exports or imports.